A policy writer submits one sentence and is surprised to get two rules back, so he suspects a duplicate. In the content moderation pipeline of the Claude Cookbook guide "Content policy enforcement with Claude", that outcome is legitimate. His sentence has two parts, like the guide's synthetic Python example:

```python
addition = compile_single_rule(
    "Sign-up bonus offers greater than $1000 must be flagged for review, "
    "and in New Jersey they are blocked outright.",
    active,
    schema,
    context_schema,
)
```

`compile_single_rule` has Claude turn one sentence into rules, and its prompt forbids collapsing or dropping any part. The guide's run produced a `flag` rule scoped to states other than `NJ` and a `block` rule scoped to `NJ`. Both tested the same model-judged field, `signup_bonus_over_1000`, for `true`.